**If Claude Opus 5.5 can read a Sonnet 5.5 thinking block, does my history still have to be untouched?**

Yes. Preserved thinking on the Claude API puts each replayed `thinking` block through two tests. The model check asks whether the current model reads blocks from the model that produced this one, and the prefix check asks whether the conversation before the block is unchanged. Passing the first does not excuse a block from the second: a model that reads another model's block also prefix-checks it. As observed on 2026-10-14, a Claude Sonnet 5.5 or Claude Haiku 5.5 block replayed to Claude Opus 5.5 reported `[]` (no findings) when the history was intact. Once the first user message had been edited, the same replay produced a `prefix_binding_mismatch` drop.